A developer calling Zoom Contact Center endpoints for inboxes, logs, messaging, notes, operating hours or queues has to know which OAuth scope each call is mapped to. Most of these scope strings name an action (read, write, update, delete, or once patch), then a resource, then `admin`, as in `contact_center:write:inbox:admin` for creating an inbox. The endpoint-to-scope tables are kept in `granular-scopes.md`, under `partner-built/zoom-plugin/skills/oauth/references/` in `anthropics/knowledge-work-plugins`, where they serve the Zoom plugin for Claude.